**`listRecordings` and `deleteRecording`**

`listRecordings` is the Zoom Contact Center API operation that lists recordings, and `deleteRecording` is the one that deletes a single recording identified by `{recordingId}`. They are two of the four operations under the Recordings tag, and their paths follow the base URL `https://api.zoom.us/v2`.

```
GET    /contact_center/recordings                listRecordings
DELETE /contact_center/recordings/{recordingId}  deleteRecording
```